**Bringing isolated Claude Code work back to the main branch**

Code written by a Claude Code instance in an isolated folder eventually has to join the rest of the project. When that folder is a Git worktree, meaning a complete project copy with its own branch, the route back is familiar to any Git user. Wait until the instance has finished the feature, commit what it produced, then merge into main. This is an ordinary Git branch merge, repeated for each worktree that has completed work.